# Worked example: reading one Claude Code session's activities

An administrator collects the activities from the Compliance API feed (GET `/v1/compliance/activities`) that share one `session_id`. Three of them are shown here, abridged, with `actor` and some other fields left out.

```json
[
  {"type": "ccr_session_created", "session_id": "cse_01HX..."},
  {"type": "ccr_session_file_added", "session_id": "cse_01HX...",
   "file_id": "file_01HX...", "size_bytes": 20480},
  {"type": "ccr_session_deleted", "session_id": "cse_01HX..."}
]
```

The first record, `ccr_session_created`, says that a session came into being. A session in Claude Code is one coding interaction with Claude.

The second shows a user adding a file of 20,480 bytes. Had the size been unknown, `size_bytes` would be missing. The presence of `file_id` shows that the file came through the Files API, so the administrator can look for the `platform_file_uploaded` activity with that same ID. A file that reached the session without a Files API upload has no `file_id`. One record also does not prove that only one file was added, since not every added file produces `ccr_session_file_added`.

The last record, `ccr_session_deleted`, reports the deletion of the session named in `session_id`.

Suppose the collection also held a `ccr_session_tags_updated` activity for this session. It would mean that the session's tags changed. The administrator would read `set_claude_project_tag_key_ids` for the tag keys that received a new or changed value, and `removed_claude_project_tag_key_ids` for the keys that lost their value. Both arrays are optional and contain tagged IDs of tag keys. The activity for a routine's tags, `ccr_routine_tags_updated`, reports its changes through the same two arrays.